To have an existing Claude Managed Agents (beta) agent start a session every Friday at 8:00 PM New York time from Python, pass its ID, an environment ID, an opening message and a cron schedule to one SDK call. The SDK adds the `managed-agents-2026-04-01` beta header itself. That call is `client.beta.deployments.create`:

```python
deployment = client.beta.deployments.create(
    name="Weekly compliance scan",
    agent=agent.id,
    environment_id=environment.id,
    async_tools={"type": "enabled"},
    initial_events=[{"type": "user.message", "content": [{"type": "text", "text": "Run the weekly compliance scan."}]}],
    schedule={"type": "cron", "expression": "0 20 * * 5", "timezone": "America/New_York"},
)
```